`IZoomSDKVirtualAudioMicEvent` is the interface that a class implements to act as a virtual microphone in the Zoom Windows Meeting SDK. It comes from `<rawdata/rawdata_audio_helper_interface.h>` and has four callbacks: `onMicInitialize`, where the sender is stored, followed by `onMicStartSend`, `onMicStopSend` and `onMicUninitialized`. The Zoom plugin's example saves the sender like this:

```cpp
#include <rawdata/rawdata_audio_helper_interface.h>

void onMicInitialize(IZoomSDKAudioRawDataSender* pSender) override {
    audio_sender_ = pSender;
}
```